**Q: I'm fairly new to this. If we miss the February 16, 2027 deadline for the auto mode updates, I assume Claude Code will show an obvious error telling us what to fix?**

Not always. Anthropic's December 18, 2026 notice warned that users who don't make the required updates before February 16, 2027 may lose access to auto mode, and that scripts, CI jobs and runners may fail, "in some cases without a clear error." From that date auto mode will require server-side safety checks. Check your Claude Code versions, gateways, scripts and self-hosted runners before the deadline instead of waiting for an error message.